A matching issuer URL pins down one customer only when that issuer belongs to a single customer. Claude Managed Agents works that way, with a unique URL per customer, while certain other issuers cover many customers at once. An authorization server that accepts workload authorization grants, the short-lived agent JWTs in beta and available by request, should therefore consider one more comparison during its issuer check: matching the customer against the grant's `tenant` claim.